**`client.messages.count_tokens` in the Python SDK**

In the Anthropic Python SDK, `client.messages.count_tokens` takes a model and a message list, and the `input_tokens` attribute of its result gives the token count. The Claude Cookbook context engineering notebook (March 20, 2026) wraps it with an in-memory dict so repeat runs are fast:

```python
import anthropic

client = anthropic.Anthropic()
MODEL = "claude-sonnet-4-6"
_token_cache: dict[str, int] = {}

def count_tokens(text: str) -> int:
    if text not in _token_cache:
        _token_cache[text] = client.messages.count_tokens(
            model=MODEL, messages=[{"role": "user", "content": text}]
        ).input_tokens
    return _token_cache[text]
```